Pinning is the effect that the Update Plugin endpoint (`POST /v1/organizations/plugins/{plugin_id}`) has on the served version of an organization-owned Plugin, meaning the version that members receive. Once a Plugin is pinned, later uploads through the Plugins API are still stored, but they no longer change what is served. One exception applies: a version from claude.ai might still change what is served. Neither the API nor claude.ai can currently undo a pin. The Plugins API is offered to Claude Enterprise organizations only.